**Where does the customer's ID go on a billed request?**

*New to linked billing on the Claude API. I know how to say that a customer pays, but how do I say which one?*

In a header. When `billing_policy` sets `bill_to: "user_profile"`, send the customer's user profile ID like this:

```
anthropic-user-profile-id: <customer's user profile ID>
```

A user profile is the record on your side that the customer's Claude organization gets linked to. Leave the header off and the request fails with 400 `user_profile_required`. There is one exception: a request authenticated with the customer's own access token doesn't need the header. Linked billing is in beta, and any request that sends `billing_policy` also needs the `user-profiles-billing-2026-10-01` beta header.